**Q: Can Claude Code cloud sessions run on our own machines or containers? If so, where does an operator begin?**

They can, through `claude self-hosted-runner`, which requires Claude Code v2.1.224 or later. It starts a runner, a process that registers the machine or container with a self-hosted environment and hosts Claude Code cloud sessions on your infrastructure. Begin with the guided operator walkthrough:

```bash
claude self-hosted-runner setup
```

Two more subcommands cover later needs. `claude self-hosted-runner doctor` diagnoses a runner you've already deployed, and `claude self-hosted-runner orchestrator` spawns on-demand runners.